A travel-booking assistant gives Claude a flight-search tool, and the developer has set `strict: true` on it. A teammate who knows the data retention terms for schema-shaped responses asks whether the tool setting has separate terms they must look up.

It has the same ones. Setting `strict: true` on tools is called strict tool use on Claude Platform, and it runs through the same grammar pipeline as structured outputs, the feature that makes Claude's response follow a JSON schema sent with the request. The zero data retention (ZDR) terms for structured outputs therefore cover it too. Eligibility is qualified, with restrictions applying to Covered Models. Prompts and Claude's outputs are not stored, and the JSON schema alone is cached, for up to 24 hours since last use. In the booking assistant, the cached item is the flight-search tool's schema.